Right after connecting a record label's bucket, a QA engineer at a music licensing search tool wants to type one quick prompt into the staging screen to see whether Claude answers. The label also brings its own key, and that part of the checklist is still open.

The prompt has to wait. Under Enterprise Frontier Safeguards (EFS) on Claude Platform, if the customer uses a key, no request may go through the customer's linked workspace (the workspace tied to its user profile) until the key is attached. A test request counts as a request.

The platform has two ways to order the Admin API work. It can attach the key in the same request that attaches the bucket and turns off Anthropic Human Review, or it can attach the key in a later request. With the second option, the workspace receives nothing between the two calls. QA starts once the key is attached.